Mei leads infrastructure at a logistics firm. She wants developers to sign in to Claude Code with their company accounts through a service her team hosts, and she needs to break the project into tickets.

Claude apps gateway is that service, and running it involves three pieces of work. First, register an OAuth client for the gateway in the company's identity provider (IdP), the system that holds employee logins. Second, deploy the gateway as a container, for example on Kubernetes or Cloud Run. Third, operate it day to day, which covers health checks, secret rotation, upgrades and security.

The gateway's options live in a file named `gateway.yaml`, which it reads at boot. One ticket belongs ahead of the hosting decision: choosing the gateway's address, because Claude Code refuses at sign-in a gateway whose hostname resolves to a public IP address.